Claude Academy's anatomy explorer use case shows what Claude delivers from a detailed prompt: a fully functional React application. The app carries the visual design, interaction patterns and educational content that the prompt specified. It can be used immediately in the artifact viewer, the dedicated window beside the conversation where Claude displays artifacts, its standalone interactive outputs.